**Q: I assumed the requirements step for an agent project is something the engineering team settles internally. Is that how Anthropic's zero trust guide treats it?**

A: No. Phase 1 of the agent implementation workflow in Anthropic's "Zero Trust for AI Agents" guide, titled "Identify requirements," involves several groups. It says to get security, legal, compliance and business stakeholders aligned before you build.

The phase asks you to define three things: the regulatory requirements you need to meet, the operational goals you are trying to accomplish, and the constraints you are working within. This work comes ahead of the later phases, which cover topics such as supply chain risks, agent boundaries and prompt injection.